**How to keep a Claude Haiku 5.5 bash agent at the lower price tier**

Claude Haiku 5.5 is priced by prompt length. A Claude API request whose prompt is over 100,000 tokens pays the higher of two sets of prices. An agent that uses the bash tool can manage this in five steps.

1. **Start with the fixed tokens.** With at least one tool present, the automatic tool use system prompt on Haiku 5.5 takes 286 tokens when `tool_choice` is `auto` or `none`, and 406 when it is `any` or `tool`. (Haiku 4.5 takes 496 and 588.) The bash definition is additional: 325 input tokens on Claude 4.7 and later models and Claude Mythos Preview, and 244 on Claude 4.6 and earlier models. Haiku 5.5 with `auto` therefore carries 286 + 325 = 611 tokens.
2. **Limit what commands return.** Bash consumes further tokens through stdout and stderr, error messages and large file contents. Have the agent read part of a log in place of the whole file.
3. **Count cached tokens in the total.** Prompt length covers all input tokens, cache reads and cache writes included. A prompt with 92,000 tokens read from cache and 11,000 new tokens is 103,000 tokens long and pays the higher prices.
4. **Check before each call.** The threshold is tested one request at a time, so estimate the next prompt and shorten it if it would pass 100,000 tokens.
5. **Record an overrun against that request only.** If the fortieth request crosses the line, the thirty-nine before it keep the prices they were billed at.